# Desk card: exact strings for Claude Managed Agents

Two sets of strings get typed by hand in most Claude Managed Agents (beta) projects: the model ID and the types of events the application sends.

## Supported models, grouped by version

| Version in the ID | Model IDs |
| --- | --- |
| 5-6 | `claude-opus-5-6`, `claude-sonnet-5-6` |
| 5-5 | `claude-opus-5-5`, `claude-sonnet-5-5`, `claude-haiku-5-5` |
| 5-2 | `claude-fable-5-2`, `claude-mythos-5-2` |
| 5-1 | `claude-fable-5-1`, `claude-mythos-5-1` |
| 5 | `claude-opus-5`, `claude-sonnet-5`, `claude-fable-5`, `claude-mythos-5` |
| 4-8 | `claude-opus-4-8` |
| 4-7 | `claude-opus-4-7` |
| 4-6 | `claude-opus-4-6`, `claude-sonnet-4-6` |
| 4-5, with date | `claude-opus-4-5-20251101`, `claude-haiku-4-5-20251001` |
| None | `claude-mythos-preview` |

Only two IDs end in a date, and the dates differ: `20251101` for Opus and `20251001` for Haiku. The families do not share every version, so copy an ID from the table instead of assembling one.

## User events, grouped by purpose

- To send text, an image, or a document, use `user.message`.
- To set an outcome for the agent to work toward, use `user.define_outcome`.
- To stop the agent while it runs, use `user.interrupt`.
- To approve or deny a tool call when a permission policy requires confirmation, use `user.tool_confirmation`.
- To answer a call to one of your custom tools, use `user.custom_tool_result`.
- To provide `agent_toolset` results, use `user.tool_result`, which applies only to sessions with `self_hosted` environments.

One string never belongs in any of these six events. A `{"type": "redacted"}` content block in a user event makes the API respond with a 400 error.